At a plant nursery, an intern relays messages by hand: she reads what Claude wants clicked in the desktop seed-ordering program, clicks it, captures the screen and pastes the picture into the next request. One order takes her an afternoon.

She is acting out the agent loop, the core of any integration with the computer use tool (`computer_toolset_20260801`) on the Claude API. The agent loop is a program that handles the communication between Claude and the computing environment. It repeats one cycle without user input:

- Claude requests actions as `tool_use` blocks, with a `stop_reason` of `tool_use`.
- The application runs those actions, in order, in its own environment.
- The results, such as screenshots and command outputs, go back to Claude in `tool_result` blocks.

The nursery's developer writes this cycle once, and it turns until Claude answers with text and requests no further tools.